Nothing seems to happen in a car rental firm's Go reporting job. The developer let Claude's executed code call the fleet availability tool, but her response loop only prints code output, so her own function never runs and the report stalls.

She is using programmatic tool calling on the Claude API, where a tool sets `AllowedCallers` and is declared beside `CodeExecutionTool20260120Param`. In the Go SDK, a pending call to such a tool comes back in the response as a `ToolUseBlock`. Her loop needs a case for it:

```go
for _, block := range response.Content {
    switch block.AsAny().(type) {
    case anthropic.ToolUseBlock:
        // pending call: run the tool and prepare its tool_result
    }
}
```

After running the tool she sends another request. It must pass the container id, otherwise the API rejects it, and its user message must contain only `tool_result` blocks.